**Q: How do I validate a Claude apps gateway config without actually launching the gateway?**

Use the check that Claude Code 2.1.334 introduced:

```bash
claude gateway --config <file> --check config
```

It checks the config file and does not start the gateway. Version 2.1.334 also made real starts more informative. A start now reports a bad managed policy before it connects to Postgres. In addition, the Claude apps gateway warns at startup when a managed MCP server holds a `${...}` placeholder that Claude Code would send as written, meaning the literal placeholder text would go out.